Diego, a DevOps contractor setting up a client's build pipeline, wants to see which workload sign-in rules the client already has, then add one if nothing suitable exists.

The Claude API calls these federation rules, and both of Diego's steps use the same beta path. Only the HTTP method differs:

```
GET  /v1/organizations/federation_rules
POST /v1/organizations/federation_rules
```

`GET` is List Federation Rules, which he calls first to see what is there. `POST` is Create Federation Rule, which makes the new one. Neither path includes a rule ID.

Both requests require an OAuth access token with the `org:admin` scope, even the one that only reads. Diego can obtain it from `ant auth login --scope org:admin` or from a workload identity federation rule. If the client hands him an Admin API key instead, neither endpoint will accept it.